**Why Opus 5.5 is selectable when the Claude Code allowlist names Opus 5**

An administrator lists `"claude-opus-5"` as an allowed model in Claude Code and finds that users can also select Opus 5.5. That is the default behavior of `availableModels`: a later version whose ID extends a listed ID is permitted too. Two managed-only settings, each needing v2.1.283 or newer, change the outcome. `availableModelsMatch` can hold every ID entry to its named version, while `deniedModels` blocks a particular release:

```json
{
  "availableModels": ["claude-opus-5"],
  "deniedModels": ["claude-opus-5-5"]
}
```